**A read-only shell command asked for permission on Windows**

Claude Code has a built-in set of read-only Bash commands that run without approval in Manual mode, so a prompt for a read-only command can be surprising. On Windows, look at the arguments: if one of them names a share on another computer, in the form `\\server\share\file`, the prompt is expected, for Bash and PowerShell commands alike. That argument is a UNC path, and the prompt comes from the check that shell commands have for themselves, not from the network-path check on Read, Grep, and Glob.